**Claude Tag commands**

A command in Claude Tag is a message made of `@Claude` followed immediately by one of a few exact words that begin with `!`. Claude matches the message against that word and runs a fixed action instead of starting a normal turn. This message is a command:

```text
@Claude !help
```

Only the specific words that Claude Tag recognizes count as commands, and the set that is available can differ from one workspace to another.